A board treasurer is writing a background note for fellow trustees. She wants to explain when Anthropic first made an offer aimed at charities and what that original offer contained.

The program is Claude for Nonprofits, and Anthropic launched it in December 2025, the December before it announced the Claude for Nonprofits plugin on October 26, 2026. The launch had three parts. The first was pricing, with discounts of up to 75%. The second was a group of connectors for Blackbaud, Candid, and Benevity. The third was training: a free AI Fluency course that Anthropic built with GivingTuesday. The treasurer's note should keep the words "up to," because 75% was the ceiling of the launch discounts, and it should treat the plugin as a later addition to the program.